WRTN operates as a consumer AI aggregator in South Korea and Japan, and its strategy follows a regional pattern described by co-founder Djay Lee in Anthropic's case study on the company. Lee said: "In the last couple of decades in Korea, Japan, and the broader Asian market, we've seen local tech startups outcompete big techs by aggregating and localizing services and creating high loyalty customers in a dense population." WRTN applies that approach to AI services.